A university librarian named Oksana is connecting a catalogue-search function to Claude on Amazon Bedrock. She has two separate questions in her notes: where to explain the occasions on which the search is useful, and where to spell out the inputs it takes.

A tool definition for Claude has two main parts, and each answers one of her questions. At the top sit the tool's name and description, which help Claude understand when to use the tool. Below them is the actual schema, written in JSON Schema (a standard way to validate data), which describes the function's arguments in detail. Oksana therefore puts her explanation of when a catalogue search makes sense into the description at the top, and she puts the details of each argument her function accepts into the schema at the bottom.